"Failure Modes To Avoid," a list in the Zoom plugin's Contact Center App Lifecycle and Context Switching guide, includes two warnings about lifecycle. The first is against hard cleanup on a tab switch instead of at engagement end. The second is against "Assuming visibility equals process lifetime." A Zoom Contact Center app instance may remain alive while its visible context changes as agents move between engagements.